Claude Managed Agents' reference custom tool loop in Python accepts approvals from outside the running process. A different client can approve a tool call, and so can an earlier run of the same process. When an allow arrives while a prompt for that call is still open, the prompt ends. The openness also admits an unwanted approver: a script that holds an API key, a Claude API access token or a self-hosted worker's cloud credentials could approve its own call.